At a video production house, Malik unassigned a departed editor from the Anthropic app in the company's Identity Provider (IdP). A week later the editor's name still shows in the Claude user list.

This is how Just-in-time (JIT) provisioning behaves without group mappings, in both Claude and Claude Console. JIT creates a membership at first login: anyone assigned to the Anthropic IdP app is provisioned with the User role, and each new member uses one of the organization's available seats. Later changes to roles and seat types are made manually.

Removal is manual as well. The editor can no longer log in, because the IdP assignment is gone, but the entry stays in the user list until the editor attempts to log in or someone removes it. To clear it now, Malik removes the user by hand in Claude's settings.